**When server-managed settings updates reach running Claude Code sessions**

Server-managed settings, which Owners on Claude for Teams and Claude for Enterprise configure in the claude.ai console, mostly update live: Claude Code applies the majority of changes to running sessions with no restart. Certain updates take effect only at the next launch. These include OpenTelemetry exporter configuration, the `model` key, and removing a variable from the `env` block.